**Q: My MCP server is small and I'd love to avoid adding a database. Can I keep webhook subscriptions in memory?**

Yes, provided you grant short TTLs. Under SEP-3415, the MCP Events Extension (created 2026-10-05, Final), a server controls how durable its webhook subscription state must be through the TTL (time to live) it grants.

Short TTLs suit soft in-memory state. Clients hold the canonical subscription list and rebuild server state by resubscribing, so a crash never orphans a client. A client that vanishes stops refreshing, so it never leaks resources on your side.

Granting long or no-expiry TTLs is a different commitment: the server opts into persisting those subscriptions for the granted lifetime. If you have no durable storage, keep the grants short.